**Q: The reads from my GEO study are on disk now. How do I make the CSV that nf-core pipelines take as input?**

A: That file is the samplesheet, and the nextflow-development skill in Anthropic's bio-research plugin builds an nf-core-compatible one with the `samplesheet` command of `sra_geo_fetch.py`:

```bash
python scripts/sra_geo_fetch.py samplesheet <GEO_ID> \
    --fastq-dir <FASTQ_DIR> \
    -o samplesheet.csv
```

It has three options. `-f, --fastq-dir` points to the directory containing the downloaded FASTQ files and is required. `-o, --output` sets the path of the samplesheet and defaults to samplesheet.csv. `-p, --pipeline` names the target pipeline, which is auto-detected if you don't specify it. With reads for GSE110004 in `./fastq`, you would pass `GSE110004` and `--fastq-dir ./fastq`.